**Reading the Claude Console during a connector sign-up launch: a glossary of labels**

These labels appear while you ask Anthropic to turn on sign-up from your connector, the beta **Continue with Claude** dialog box shown to people who add your connector. Anthropic reviews the connector first. "The app" is your live server's OAuth app.

**Testing / Active.** The app's status. A connector review is usually requested once it reads **Active**. From **Testing**, publish the app for review.

**Who can link.** This should read **Any Claude user** before you continue. If the app is limited to your organization, open it to other people. Also show your login page's Claude sign-in button to everyone before you submit, because users who sign up through the dialog box rely on that button to get back in.

**Submit for review.** The button under **Connectors** on the app's **Settings** tab. Click it from the organization's default workspace, as requests from other workspaces fail. Usually no other review should be open, and an earlier connector request counts as one.

**Submit connectors for review.** The dialog box that follows. Choose as many as 10 connectors, each with a server that uses this app's client ID, then click **Submit for review**.

**Sign-up with Claude.** The column in the connector's row where the outcome appears, since Anthropic sends no email. Its values:

- **Test link only:** only the test page shows the dialog box. An approved connector also reads this way until Anthropic turns the dialog box on.
- **In review:** Anthropic's review is underway.
- **Live:** users get the dialog box within about 2 hours. Test from your listing as soon as it appears.
- **Not approved:** Anthropic support can explain the reason, and you may request the review again.